**Worked example: following one shopping question to its answer**

This trace follows the Claude Cookbook's Pinecone tutorial on retrieval-augmented generation (RAG), a Python notebook dated February 18, 2024 and written for claude-2.1. The input, `USER_QUESTION`, is "I want to get my daughter more interested in science. What kind of gifts should I get her?"

Claude is called twice along the way. Call one converts that question into search keywords. Pinecone is then queried for each keyword, and the text of every match is gathered into a single list:

```python
for search_result in search_results.matches:
    results_list.append(search_result["metadata"]["description"])
```

Next, a helper named `format_results` arranges the list in a search template that, according to the tutorial, Claude was trained with. For a list of two descriptions, shown here as placeholders, the output looks like this:

```
<search_results>
<item index="1">
<page_content>
(first product description)
</page_content>
</item>
<item index="2">
<page_content>
(second product description)
</page_content>
</item>
</search_results>
```

Numbering begins at 1, and the items are joined with newlines inside one outer pair of tags.

Call two answers the original question from those descriptions. `create_answer_prompt` combines the formatted block and the question into one `\n\nHuman: ... \n\nAssistant:` string, and `get_completion` sends it through `client`, an `anthropic.Anthropic` client:

```python
def get_completion(prompt):
    completion = client.completions.create(
        model="claude-2.1",
        prompt=prompt,
        max_tokens_to_sample=1024,
    )
    return completion.completion

answer = get_completion(create_answer_prompt(results_list, USER_QUESTION))
print(answer)
```

The same helper serves both calls. Its prompt-string style, with `max_tokens_to_sample` set to 1024, was written for the older claude-2.1 model.